An accessibility specialist reviewing a transit app pastes cropped screenshots into her messages and types out by hand how each control is labeled, so that Claude knows which toggle she is asking about.

Claude Code Desktop can supply those details for her. In the iOS Simulator pane, which shows the app on a simulated device beside the conversation, she clicks **Select element**, clicks the toggle on the device screen, and chooses **Add to chat**. When she sends the message, Claude receives details of every element she added, such as a picture of it and its accessibility label and value.

Adding elements this way requires Claude Desktop v18.58791.0 or later. The pane is in public beta on macOS for Pro, Max, Ultra, Team, and Enterprise plans, apart from Enterprise organizations with a HIPAA configuration enabled and third-party provider users.